Building a site for a podcast, Jamal lost track of which local servers were still running. Opening an audio clip in Claude Desktop showed it as text, and he reopened his episode list after every edit by Claude to see the result.

Claude Desktop v1.13576.0 (2026-06-16) changed all three things in Code. It added running dev servers to the Background tasks panel, with stop and open-preview actions, so Jamal can see a server there, open its preview, or stop it.

The release also improved the Code file viewer. Images, video, and audio play inline instead of showing as text, which covers his clips and cover art. Markdown, CSV, and image files refresh automatically when Claude edits them, so his CSV episode list updates while it stays open in the viewer.